# Test plan for a local session transcript parser

Before shipping a client for the Compliance API messages endpoint (`GET /v1/compliance/apps/sessions/local/{session_id}/messages`), run it against the fixtures below. The endpoint covers local sessions, which run on users' machines. It is available only to Claude Enterprise organizations, and some product coverage is in beta.

**Test 1: short page with more to come.**
Fixture: a request with no `limit` (default 100, maximum 1,000) returns 37 messages and a non-null `next_page`.
Expected: the client requests again with that value in `page`. Pages can be cut short by the response size limit, so the client stops only when `next_page` is `null`.

**Test 2: ordering.**
Fixture: one walk with no `order`, another with `order=desc`.
Expected: the first yields oldest messages first, and the second yields the reverse.

**Test 3: an attached image.**
Fixture:

```json
{ "type": "text", "text": "[image content not shown]", "truncated": true }
```

Expected: the client renders this as a placeholder and does not look for image bytes. Images, PDFs, and other binary or structured blocks are never returned. Each becomes a `text` block in the pattern `[<block type> content not shown]`.

**Test 4: connector text stored in a file.**
Fixture: a connector call whose `input` holds only a file reference, followed by a saved result holding a path and a short preview.
Expected: no parse error and no claim that the preview is the full text, since text kept in a file is not returned with the connector call.

**Test 5: attribution.**
Fixture: `session.user.email_address` is `null`.
Expected: the client does not mark the account as deleted. That field is always `null` here because the endpoint doesn't resolve addresses. The client looks up `user.id` through the list endpoint or `GET /v1/compliance/apps/sessions/local/{session_id}`.